When a page fails to load in his site-monitoring tool, a QA engineer squeezes everything he knows into one error sentence. The picture of the broken page, which explains the failure best, never reaches the model.

The Anthropic TypeScript SDK has `ToolError` for this case. A tool's `run` function throws it to return structured content blocks as the error result instead of just a string message. The beta tool runner catches the error and sends its content back to the model with `is_error: true`.

```ts
import { ToolError } from '@anthropic-ai/sdk/resources/beta/messages';

// inside the catch block of the tool's run function
throw new ToolError([
  { type: 'text', text: `Failed to screenshot ${input.url}: ${e.message}` },
  { type: 'image', source: { type: 'base64', data: errorScreenshot, media_type: 'image/png' } },
]);
```

One exception applies: from a browser or computer toolset, only a `ToolError`'s text blocks are sent, so an image block thrown there is not delivered.